A machine learning researcher sees a new model's score jump far above its predecessor's and assumes her test harness is broken. She wonders how another team settled a similar doubt.

Cognition, which builds the AI software engineer Devin, reacted the same way when Claude Fable 5 scored about 30% on the hardest subset of its Frontier Code benchmark, where the prior Opus model had scored around 10%. The team's first reaction was suspicion: "Is there a bug? This can't be true."

At Cognition, a benchmark jump usually brings weeks of argument among engineers over whether the model is actually better in practice. With Claude Fable 5, the dogfooding, meaning the team's own everyday use, agreed with the numbers. "It was kind of a shocker, honestly," said Silas Alberti, Cognition's SVP of Research.